**When `pbcopy` fails inside the Claude Code sandbox**

Clipboard commands such as `pbcopy` can fail when they run inside Claude Code's sandbox. For that situation, the September 9, 2026 release, Claude Code 2.1.267, revised the sandbox guidance given to Claude. With the revision in place, a clipboard failure in the sandbox leads Claude to recommend a slash command to the user, and that command is `/copy`.